A craft brewery's marketing tool drafts can-label copy with Claude on Amazon Bedrock. Its developer wants to move to Claude Platform on AWS, which Anthropic operates, and assumes that because both are reached through AWS, one changed setting will do.

The move reaches across the integration. SigV4, the AWS request-signing method, is still supported, but its signing context is different. The base URL, API format, model IDs, SDK client and package, streaming format, request headers and region availability belong on the change list too. How far each one moves depends on whether the tool uses `bedrock-mantle` or `bedrock-runtime` today. Signing up also provisions a new Anthropic organization.

One extra step comes before the first request: enable outbound web identity federation once for each AWS account that hasn't used Claude Platform on AWS. Otherwise every request fails with a federation error.